A PHP application that loses its connection to a Claude Managed Agents session and rejoins mid-session can meet the same event in two places: the stored history and the live event stream. Handling both copies would, for example, print an agent message twice. The remedy is to read the history first and note each event ID, then follow live events while ignoring IDs already noted. In the PHP SDK's beta namespace, `$client->beta->sessions->events->list()` supplies the history and `$client->beta->sessions->events->streamStream()` supplies the live events. This list-then-tail sequence is the dedupe pattern for reconnecting.